**How to check Python types in Claude Code with the Pyright LSP plugin**

This guide covers Pyright LSP, a plugin from the Claude marketplace that brings real-time type checking, error detection and code intelligence to Python work in Claude Code. It is built on Pyright, Microsoft's static type checker for Python, and runs as a language server.

**Step 1: Install the plugin.** Installation is the condition for everything that follows, since the automatic behavior described below begins only once Pyright LSP is installed.

**Step 2: Open a Python file.** The language server activates automatically when you open Python files. The plugin supports `.py` files as well as `.pyi` stub files, and its listing says that it serves Python projects of any size.

**Step 3: Ask Claude about types.** A plain-language request is how you draw on the type checking. The plugin's listing gives two examples of what you can ask:

- "check this file for type errors"
- "what type issues are in my Python code"

**What happens with the results.** Pyright produces diagnostics, which are its reports on the code it has analyzed. The listing states that Claude will use these diagnostics for two purposes: to identify type errors and to provide more accurate code suggestions.